**Developer role: usage, cost, and rate limit visibility on Claude Platform on AWS**

The **Developer** role, one of two Claude Console roles on Claude Platform on AWS, provides read access to usage, cost, and rate limit information. It doesn't extend to requesting higher rate limits or to setting monthly spend limits for the organization and its workspaces. Those actions belong to **Admin**, the role that grants all Console pages and settings available for Claude Platform on AWS.